# Decision guide: will my Claude Code session ask the server for auto mode review?

In auto mode, a classifier checks Claude's actions in place of permission prompts. Claude Code can hand that check to the server. Find your connection below to see whether your session does so.

**Is it a cloud session in an Anthropic-hosted environment?** It asks regardless of plan if you started it on the web, in the mobile app, or in the desktop app with **Cloud** selected. One launched by a cloud scheduled task asks as Anthropic rolls the feature out.

**Is it a signed-in Claude apps gateway session?** You need Claude Code v2.1.280 or later.

**Do you use a cloud provider, gateway, or proxy?** With v2.1.278 or later, asking is the default on any plan for Claude Platform on AWS, Amazon Bedrock, Google Cloud's Agent Platform, Microsoft Foundry, and any setup where `ANTHROPIC_BASE_URL` names an LLM gateway or proxy.

**Do you connect directly to the Anthropic API?** Asking follows Anthropic's rollout and these minimums:

| Session | Minimum version |
| :- | :- |
| Interactive terminal on Pro, Max, Ultra, Team | v2.1.271 |
| Interactive terminal on Enterprise or a Claude API account | v2.1.278 |
| `-p`, VS Code extension | v2.1.278 |
| Agent SDK, desktop app | v2.1.281 |

Two details change the direct-connection answer. From v2.1.282, a session of any kind that doesn't fetch feature flags, for instance because telemetry is off, asks by default. If a session doesn't have server review yet, `CLAUDE_CODE_AUTO_MODE_SERVER=1` enables it on v2.1.281 or later, unless `CLAUDE_CODE_DISABLE_EXPERIMENTAL_BETAS=1` is what keeps it off.